**Self-test: is the problem in the request or in the organization?**

These questions cover registering an Amazon S3 bucket through the Claude Admin API for customer-owned storage, a feature of Enterprise Frontier Safeguards (EFS, in beta). The request's `provider_config` object identifies the bucket.

**1. An engineer writes `"type": "s3"`. What is wrong?**
The value for an Amazon S3 bucket is `aws`.

**2. The security team's AWS account runs the script, and the storage team's account owns the bucket. Which ID goes in `account_id`?**
The storage team's ID goes there. The field holds the 12-digit ID of the owning AWS account, written as a string such as `"111122223333"`.

**3. Why do `acme.claude.retention` and `acme-claude-` both break the `bucket_name` rules?**
The first contains dots, and the second ends with a hyphen. A name has 3 to 63 lowercase letters, digits and hyphens, starts and ends with a letter or digit, and is globally unique.

**4. The setup file will create the bucket. Can the team reuse the name of a bucket that it owns today?**
No, it should choose another name.

**5. Every field is valid, but the response says to contact the Anthropic account team. What does that indicate?**
The organization can make these requests, but Anthropic hasn't approved it to use customer-owned storage.

**6. The body has `error.details.error_code` set to `organization_not_eligible`. Does a different bucket name help?**
The code concerns the organization and not the name: customer-owned storage isn't available to it.